**Q: Re-reading every thread's whole history on reconnect feels wasteful. Why not fetch only what came after the newest event I saw?**

Because you can miss events that way. In a Claude Managed Agents session with async tools (beta, header `managed-agents-2026-04-01`), an event can become readable later than an event that follows it. An earlier tool call might have been unreadable when you saw a later event, and resuming from that later event would skip the call.

To find the calls still waiting on you, list the session's threads first. Then list the events of each thread from the start. The full read is what lets you build a complete picture of the calls before you filter out the ones already answered.